**Design note: URLs and identifiers in a Keycloak realm for Managed Agents grants**

Several URLs appear when Keycloak accepts the workload authorization grants of a self-hosted Claude Managed Agents deployment, and each belongs in specific fields. Collect the deployment's issuer URL, its key set file, and the MCP server's exact URL and scope names first. Keycloak itself has to be served from a redirect-free `https` address, with a clock within less than 30 seconds of the deployment's servers.

**The deployment's issuer URL** identifies the **JWT Authorization Grant** identity provider. That provider does not use a JWKS URL: **Use JWKS URL** is off and the key set is pasted into **Validating public key**.

**The `sub` of a grant** derives from the same issuer URL. Its scheme becomes `wimse`, and `/issuers/default/agent/` plus the agent ID follow. For an issuer of `https://agents.example.com`, the form is:

```
wimse://agents.example.com/issuers/default/agent/<agent ID>
```

A tenant ID supplied by the operator for that agent substitutes for `default`. The value goes in **User ID** on the user's **Identity provider links** tab, beside the agent ID in **Username**.

**The realm's issuer URL**, such as `https://keycloak.example.com/realms/tickets`, is the target of the **Custom audience mapping** from the provider. That mapping is set on the **Advanced** tab of the deployment's client.

**The MCP server's URL** is entered in **Included Custom Audience** of an **Audience** mapper on each client scope. Each such scope bears the MCP scope's name, has **Include in token scope** enabled, and is optional on the deployment's client. The deployment's operator lists the same full URL, alone, for the realm, with no other server beneath its path.